An architect reports that file uploads fail whenever she attaches large drawings, and her project is stalled. Rafael, on the support desk, knows engineering is investigating but has no fix to announce yet.

The `/draft-response` skill from Anthropic's customer-support plugin describes a five-part approach for responding to an issue or bug:

1. Acknowledge the impact on the customer's work.
2. State what is known about the issue and its status.
3. Provide a workaround if one is available.
4. Set expectations for the resolution timeline.
5. Commit to updates at regular intervals.

Beginning with the impact follows the skill's principle of leading with empathy, which means acknowledging the customer's situation before jumping to solutions. If a support platform is connected, Claude gathers related tickets, known issues and workarounds from it before drafting Rafael's reply.